**All the gold answers in my Claude eval pass the grader. That means the answer key is validated, doesn't it?**

Only half of it. Gold answers, also called reference answers, need two separate checks.

The first is the one you ran: put the reference through the grader and confirm that it passes. Each case should ship with at least one gold answer that does. This shows that the case and the grader work together.

The second asks whether the labels are correct. Sample ten cases and independently re-derive the expected answers, working from the prompt and not from the stored answer, then compare. A wrong reference can still pass a grader that checks against it, so the first check can't stand in for this one. Wrong labels cap the accuracy you can measure for reasons unrelated to the model.